# Design note: what an eval hill-climb records, and why engagement gets its own column

This note covers the measurements kept while iterating on a Claude-powered agent with eval hill-climbing (`/claude-api hillclimb`), a loop that changes the app and reruns a fixed eval each round.

**Two questions, two columns.** A change to an agent usually works through a mechanism, for instance a memory store or a tool. Whether the mechanism engaged and whether it helped are separate matters. The score answers the second. The first needs a leading indicator tracked in a column of its own: how often the agent wrote to memory, called the tool or produced the artifact.

**Relation to the wiring probe.** Before the loop begins, a wiring probe establishes that the mechanism is able to work. It says nothing about a later round. The engagement column supplies that evidence, showing that the mechanism really fired in the round being judged.

**Reading the pair.** A score change with a flat engagement rate is probably noise or a harness artifact. Further changes wait until the cause is known.

**Where numbers live.** Each metric that influences which variant is chosen goes onto the result rows, into the status table and into the report ahead of the decision. The test of completeness is whether the user could confirm each figure from the flow directory (`.claude/hillclimb/<flow>/`) alone, using `report.html`, `narrative.md` and the per-round `vN/` files and no chat log.

**Cross-case figures.** A measure such as inter-rep consistency is calculated over many cases and has no single row to sit on. It goes into `metrics.md` as a per-variant comparison table, which the full report viewer renders.